**Same setup, but only one team's folders disappear**

An engineering manager compares two teams. Both create isolated working copies with a Claude Code `WorktreeCreate` hook, and neither wrote anything for cleanup. The git team's directories vanish on exit, while the SVN team's stay behind.

With no `WorktreeRemove` hook configured, Claude Code falls back to git when a person exits a worktree session or Claude calls the `ExitWorktree` tool. It removes the path that the `WorktreeCreate` hook returned as `git worktree remove --force` would. A worktree that git recognizes is therefore removed, and one that git doesn't recognize, such as a checkout made with a non-git version control system, stays on disk.

The SVN team should add a `WorktreeRemove` hook that checks for uncommitted work and mounted disks, then deletes the checkout. The git fallback doesn't cover cleanup by `claude remote-control`, which keeps the worktree when the hook is missing.